The chief operating officer of a mid-sized investment firm has been told to bring AI into the business. Her first draft of the plan is one line: pick the smartest model. She suspects something is missing.

Asked by Anthropic what he would tell a financial institution just getting started with AI, Strib Walker, Head of Product at the finance AI platform Rogo, pointed to operationalizing it effectively, which he called a big part of getting started. He agreed that strong underlying intelligence is important. His caution was that making that intelligence usable in real workflows takes time and effort. Concretely, he said this means building three things around it: processes, integrations, and validation layers. Following Walker's advice, her plan would keep the model choice and add time and work for each of those three.